A market-research agent built on the Claude API searches the web, runs code and sends some jobs overnight in bulk. Its developer sees one cost total and wants to know how much comes from caching, from the bulk jobs and from the tools.

The groupings on `GET /v1/organizations/analytics/cost`, part of the Usage and Cost Analytics API, answer each question. With `group_by[]=token_type`, the cache split appears in money terms. Adding `group_by[]=service_tier` reveals what already goes through batch processing. With `group_by[]=cost_type`, the charges `web_search`, `code_execution` and `session_usage` come back as rows of their own, so search and code costs are visible separately.

All `amount` values are in cents. The `service_tier` split isn't available to a Claude Enterprise organization.